**Self-test: registrations and keys in Claude Platform OAuth**

Mark each statement true or false, then read the answer. The terms carry the meanings that they have in Claude Platform OAuth, a beta service whose behavior can change.

**1. "The OAuth app is the code that our servers run."**
False. The OAuth app is a registration. It lives in your Claude organization, your company's organization account with Anthropic, and it identifies your product to `auth.claude.com`.

**2. "An OAuth app consists only of a client ID."**
False. Besides the client ID, it has a name, a logo, a homepage, and redirect URIs.

**3. "The identity provider is part of our own infrastructure."**
True. It is your service, and Anthropic is never the identity provider.

**4. "The identity provider issues long-lived credentials to the back end."**
False. The JWTs that it signs for your back end are short-lived.

**5. "The identity provider makes its public keys available."**
True. It publishes them as a JSON Web Key Set, abbreviated JWKS.

**6. "Workload Identity Federation is found in the Claude Console."**
True. It is the Claude Console feature in which your organization registers its identity provider.

**7. "Workload Identity Federation gives us Anthropic's keys to sign with."**
False. The keys are yours. Registering the identity provider is what leads Anthropic to accept JWTs signed with them.

**8. "The OAuth app and the identity provider registration are the same thing."**
False. The OAuth app says which product is making a request. The Workload Identity Federation registration says whose signed JWTs Anthropic accepts. When `auth.claude.com` authenticates the app with such a JWT, it checks the JWT against both the keys registered for that issuer and the app's settings.